# Annotated helper: removing `tool_reference` blocks from later results (Python)

This helper serves a Claude Messages API agent with async tools, where a call gets a running result (`status: "running"`) and then late results. A call that returns `tool_reference` blocks accepts only one result. A running or late result with such a block in `content`, even as its sole block, fails with the 400 error ``a `tool_result` that holds a `tool_reference` block``.

The function repairs a `tool_result` dict whose `content` is a list of blocks:

```python
def strip_references(result, ends_call, outcome_text):
    kept = [b for b in result["content"] if b["type"] != "tool_reference"]
    if kept:
        return {**result, "content": kept}
    if ends_call:
        return {**result, "content": [{"type": "text", "text": outcome_text}]}
    return None
```

**The `None` branch** covers a progress update, a result that leaves the call running. With nothing left after stripping, the result is discarded. If the `user` message is then empty, the caller skips the request and sends the call's next result when it's ready.

**The `ends_call` branch** covers the late result that ends the call. Left with no `content`, it receives a short text, `outcome_text`, that says how the call ended.

**Skip the helper for a call's first result.** Let the tool finish and send one final result made up of the `tool_reference` blocks alone. Text or other content next to them produces another 400 error, `cannot be mixed with other content`.

**Skip it when Claude might need the blocks.** Stripped blocks never reach Claude. For a progress update or an ending late result whose blocks matter, convert that one call into an ordinary call, with a single final result that has only the blocks. The agent's other calls can remain async, and the wait tool stays in `tools`.